In a narrow terminal, Claude Code doesn't place a mod's pane, so a mod that must always show something needs a second location. The `AbovePrompt` band above the prompt can serve, and checking `isPlaced` tells the mod when to switch to it. Blast Radius, which holds risky shell commands for a Proceed or Cancel decision, does exactly this; one of its screenshots shows `git reset --hard` reported in the band in a 120-column terminal.